**Q: Is there a separate endpoint for having Claude call my tools from code, or does it ride on the normal messages call? And can any model do it?**

There's no separate endpoint. The feature you're describing is programmatic tool calling, where Claude writes code that invokes your tools inside a code execution container, and every platform that supports it offers it through the Messages API. Your request needs the code execution tool at version `code_execution_20260120` or later.

Not every model can do it. Only select Claude models support programmatic tool calling, and the list differs by platform. Accepting the tool version doesn't prove support either: Claude Haiku 4.5 takes `code_execution_20260120` and later versions but doesn't support programmatic tool calling.